What has to run at startup so that a library's reading-recommendation service traces its Claude calls properly? With the Anthropic TypeScript SDK, a full OpenTelemetry setup makes three global registrations, all through `@opentelemetry/api`. The tracer provider handles spans, the timed records of work. The context manager lets SDK spans nest under the service's own spans. The propagator is what the SDK uses to send the `traceparent` and `baggage` headers.

```typescript
import { context, propagation, trace } from "@opentelemetry/api";

trace.setGlobalTracerProvider(provider);
context.setGlobalContextManager(new AsyncLocalStorageContextManager());
propagation.setGlobalPropagator(
  new CompositePropagator({
    propagators: [new W3CTraceContextPropagator(), new W3CBaggagePropagator()],
  }),
);
```

Here `provider` is a `TracerProvider` from `@opentelemetry/sdk-trace`. Order matters for it: register the tracer provider before the first SDK call that should be traced, so the service runs this block ahead of its first `client.messages.create` request to `claude-opus-5-6`.